Choosing between a snappy reply and a thorough one has stalled a developer of a plant-disease identification helper, who keeps guessing at how hard Claude should work on each farmer's question. Claude Platform turns that guess into a measurement. Effort is the setting that determines how many tokens Claude spends on a response, and an effort sweep tests it directly: one prompt goes to the Claude API once at each level (`low`, `medium`, `high`, `xhigh` and `max`, minus any that the model lacks), and the output tokens, thinking tokens and seconds for each call are laid side by side. Nothing except effort changes between calls, so the levels can be compared on equal terms. The developer should use real farmer questions, read the answers next to the counts, and compare averages over many prompts, since individual runs vary.